# Questions and answers: Claude Code errors that tell you what to do next

Several Claude Code runtime messages contain their own instruction or explanation.

**`/restart` was rejected. What replaces it?**
The full text is `Can't /restart here. Exit and run claude respawn --all`. Exit, and in your shell run:

```bash
claude respawn --all
```

**The background service lacks my key. How do I get into the session?**
Claude Code shows `Run claude --resume <id> — the background service lacks this terminal's key or token` when this terminal's key or token is missing from the background service. Resume the session with the command that the message gives:

```bash
claude --resume <id>
```

**What does a dead terminal host mean?**
In a background session, `This session's terminal host process died` reports that the process hosting the session's terminal has ended. The other form, `terminal host process died — press Enter to restart`, adds the remedy of pressing Enter.

**My hook calls an MCP tool and I got an approval error. Did the hook decide anything?**
No. With `MCP tool "<tool>" on server "<server>" needs a person's approval, which a hook's call can't ask for`, the hook produced no verdict. The MCP (Model Context Protocol) tool requires approval from a person, and a call made by a hook has no means of requesting it. Apply the fix written in the message.

**Why does Claude Code say a design system moved?**
`This design system moved to Claude` and `This design system is moving to Claude` come from the migration of standalone Claude Design into Claude, and so does `has closed, so this server no longer works`. The support article "Migrate from standalone Claude Design to Claude" covers all three.